**X-ray notes in an uplift**

An x-ray note is the analysis context that the live pane of Claude Code's code-modernization plugin attaches, for the model only, when Claude reads a legacy file. In a same-stack uplift (an upgrade within the same technology, such as Java 8 to 17), the note carries the module's baseline, where the module stands in the working copy, and the deltas under which the delta catalog cites the file. The baseline is what the tests did on the old runtime. Whatever fails on the source runtime is part of the oracle, so it is reproduced, not fixed.